**Is one hour a hard ceiling for Idira SWA tokens presented to Anthropic? A colleague says anything over 3600 seconds can never work.**

It's the default, and it can be changed. For Workload Identity Federation with the Claude API, a JWT-SVID from Idira Secure Workload Access (SWA) should have a lifetime of `3600` seconds or less, unless you have raised the federation issuer's maximum. Lifetime is the token's `exp` claim minus its `iat` claim.

A token that lasts too long fails the exchange with the reason `jwt_lifetime_too_long`. You can fix it from either side:

- In SWA, lower the trust domain's `jwt.token_ttl`.
- In the Claude Console, raise the issuer's maximum lifetime.